**Catching lint errors and fixing them your way**

Mei-Ling leads a front-end team with firm opinions about how lint errors get resolved. Her routine with Claude Code is tedious: run the linter, paste the output into the chat, then explain once more which kinds of fixes the team accepts.

A hook and a skill can split this work. A hook is an action that Claude Code runs at a lifecycle event, and a skill is a markdown file of instructions that Claude follows.

1. Set up a `PostToolUse` hook that runs the linter and sends the errors to Claude. It fires on its event, so the pasting stops.
2. Write a skill such as `/fix-lint` holding the team's own rules for fixing those errors.

The hook covers detection, which needs no thought. The skill covers the repair, where Claude interprets the instructions and the outcome can vary.